**Per-session volume behind `/workspace` on Kubernetes**

The per-session volume is the storage that a Kubernetes install of self-hosted Claude Managed Agents mounts for `/workspace`. With the Helm chart's default values it holds 10 GiB. Its lifetime is separate from the sandbox pod, the pod where a worker runs the agent's shell and file tools. When that pod goes away, the volume remains, so the session's next message finds the files that earlier turns wrote. The volume can still be freed later, for example by archiving the session.